A governance analyst named Tomasz has never opened Claude and has never written a line of code. A colleague forwarded him a security workshop, and he wonders whether he would be lost within ten minutes.

The workshop is the "Cyber 101" virtual workshop from Anthropic and its partner Tenex, and the "101" marks it as introductory. Attendees don't need to have used Claude before, and no coding experience is needed. The session runs in three steps. It opens with the big picture. A live demo of Claude Security follows. Attendees then work hands-on alongside the presenters and leave with a triage workflow, meaning a way of sorting and ranking findings, that they can use with their team the next day. Tomasz meets the bar for attending as he is.